Receiving `[{"type": "redacted"}]` where advice was expected in Claude Managed Agents (beta) doesn't mean the agent went without guidance: it still read the full advice server-side. Every client surface shows that placeholder when the consulted model returns redacted results, as `claude-opus-5-6` does. For readable text on the event stream, pick a plaintext model such as Claude Opus 4.8, noting that some agent models pair only with redacted-result ones. The split matches the Messages API advisor tool's result variants and is set by the advisor model's policy. Amazon Bedrock has no advisor models.